**Cached input on Claude is a fixed fraction of the input price on every model, right? I hardcoded one ratio in my spreadsheet.**

That ratio will be wrong for some models. A cache read, which is input served from the prompt cache, is priced as a multiple of the model's input price, and the multiple differs from one Claude model to another. For Claude Opus 5.5 it is 0.05x: uncached input lists at $4.00 per million tokens, and cache reads list at $0.20 per million. A million cached tokens on that model therefore cost one twentieth of a million uncached ones.

Give each model its own cache-read price in your spreadsheet, and don't carry the Claude Opus 5.5 figure over to other rows.